**Claude Design is only for paying subscribers, right? I'm on the Free plan.**

That's mistaken; the Free plan is included. According to Anthropic's Claude changelog entry of December 14, 2026, which announced that Claude Design is built into Claude, the feature is available on six plans: Free, Pro, Max, Ultra, Team, and Enterprise. As a Free user you have Claude Design inside Claude, where a design can be started in any chat, in Claude Code, or from the Artifacts page, and a new design opens on a full canvas.